**Getting a server into your Claude Science chats with SSH**

To let Claude work on a machine you reach by SSH, you approve it by selecting **Allow** when Claude asks, and Claude can afterward use it in your other Claude desktop app chats as well. That prompt follows **Connect**, or **Start new chat** and sending the message. Before that, you choose the machine from the list or create an entry with **Add SSH connection**. The path starts at **Science** in the sidebar, then **Add compute** under **Remote compute**, then **Connect over SSH instead** if you see it. Version 18.57950 or later is required. SSH shell commands have no sandbox and run as you.